"We did the obvious things already, so what else is there?" asks the developer of a car-dealership chat assistant. The app streams its Claude API responses, showing text as it arrives, and uses prompt caching so that a repeated part of the prompt need not be read in full each time.

Before listing anything new, confirm from the code or logs that both features really work. For prompt caching, one sign is cache reads above zero. The check matters because time to first token includes the time to read whatever part of the prompt isn't cached.

Asked this question, `/claude-api latency-optimize` makes that check without re-teaching streaming or caching. It then lists the other changes that fit, a line each, ending with any paid lever marked as costing more. It changes nothing and closes with one priced offer to measure.